**Limiting a Claude Code runner host to an account's sessions**

An operator of a Claude Code self-hosted environment may want to control whose sessions run on a particular machine. A host-level bound on the executing account is available, but it leaves dispatch untouched, so the set of people able to send sessions to the environment stays exactly as large as before. The runner flag that sets this bound is `--lock-to-account`. Self-hosted environments are offered in public beta to Team and Enterprise plans.